"Prompting Claude Sonnet 5" is Anthropic's guide to the differences between Claude Sonnet 5 and Claude Sonnet 4.6: response length, effort and thinking-depth calibration, tool use triggering, literal instruction following, and design and frontend defaults. A separate guide, "Prompting Claude Opus 4.8", treats those same five topics for Claude Opus 4.8 and adds a sixth, subagent control.